A freelance web developer spends most of her working day in the Claude desktop app and would like her coding workspace to look like her own rather than the default. She wonders whether its appearance can be changed at all.

It can. Anthropic's Claude changelog entry "Theme Claude Code on desktop" announced that users can theme Claude Code in the Claude desktop app with mods, the add-ons that change Claude Code. A theming mod sets the Code tab's colors and a backdrop behind the conversation. To get one, she opens a local Code tab session and asks Claude to make a mod with the look she has in mind. Changing colors needs Claude Code 2.1.324 or later.